Sending traces from every workspace of a Claude API organization to one OpenTelemetry collector takes only two pieces of information: where the collector lives and which workspaces it covers. For the location, give the HTTPS base URL without the per-signal path, for instance `https://gateway.example.com`. For organization-wide coverage, use the type `all`, which takes no `workspace_ids`. Those values go in `endpoint_url` and `workspaces`, and together they form the smallest body that Create a Telemetry Destination needs:

```json
{"endpoint_url": "https://gateway.example.com", "workspaces": {"type": "all"}}
```